A C# tool that supports both old and new Claude models has to choose its thinking configuration per model. For anything before Claude 4.6, it supplies a token budget: 1024 is the smallest allowed value, and the number has to stay below `MaxTokens`, so a budget equal to `MaxTokens` is out of range. That is `ThinkingConfigEnabled` with `BudgetTokens` in the Anthropic C# SDK. From Claude 4.6 onward, the recommended mode leaves the timing and amount of thinking to the model, and its class is `ThinkingConfigAdaptive`.